A moving company books freight elevators by sending each building a completed PDF request. Some forms that Claude fills come back rejected because a value landed in the wrong box, and nothing in the process caught it beforehand.

The PDF form filling workflow that Anthropic gives as an Agent Skill example, a five-step procedure written into the Skill's instructions, checks the work twice. Step 2 edits `fields.json`, the mapping that holds a value for each form field. Before the form is filled, Step 3 validates that mapping, and any validation errors must be fixed before continuing:

```bash
python scripts/validate_fields.py fields.json
```

Step 4 fills the form, and Step 5 then verifies the result:

```bash
python scripts/verify_output.py output.pdf
```

If verification fails, the workflow returns to Step 2, where the field mapping in `fields.json` is edited. The moving company's Skill can place its own checks at the same two points.